# Where prompts and responses are kept when EFS runs on Amazon Bedrock

Storage decides whether Enterprise Frontier Safeguards (EFS), a beta on Amazon Bedrock, is actually in effect. An organization can be in one of two states, and the status label in Bedrock doesn't tell them apart.

In the first state, the organization has not yet connected its own Amazon S3 bucket. Bedrock stores copies of its prompts and responses in storage that AWS manages. Bedrock may already report EFS as `enabled`, but this setup isn't EFS. In the second state, the organization's own bucket is connected, and EFS is live. The move from one state to the other comes from connecting the bucket, not from the status changing.

One model calls for an extra check ahead of setup. For Claude Opus 5.6, first learn how data retention works for that model on Bedrock. When AWS confirms that zero data retention is on for Claude Opus 5.6, no bucket is required for it. Without that confirmation, the exemption doesn't apply.

The confirmation is also narrow. It speaks about Claude Opus 5.6, and an organization shouldn't assume that it carries over to the other models it calls on Bedrock. A team that has the confirmation and later wants to add a different model without a bucket asks AWS before doing so.

For the storage work itself, use AWS's EFS setup guide. The same guide is the reference for keys and Safety Cases on Bedrock, because the other pages of Anthropic's EFS guide describe the Claude Console.